**`ccr_agent_proxy_provisioning_link_submitted` and its outcomes**

`ccr_agent_proxy_provisioning_link_submitted` is recorded in the Activity Feed when a person submits a Claude Tag credential for approval through a setup link in claude.ai. The decision has its own event: `ccr_agent_proxy_provisioning_link_enabled` for approval, or `ccr_agent_proxy_provisioning_credential_rejected` for rejection. The rejection event's name contains `credential` where the other two contain `link`. As with other Claude Tag changes, the feed records these while the Compliance API is on for your organization. The Claude Tag API is in beta and limited to Claude Enterprise organizations.